After a veterinary clinic chain registers a newer Claude model by hand on the server it runs for its appointment-notes agent, the developer notices that she never chose how much effort the model should spend by default. She filled in only what was needed to get the agent saved.

The server is self-hosted Claude Managed Agents, and what she added is a model entry, a description of the model in the server's settings. An entry should set `effort_default`, which gives the model its default effort level. When that field is missing, the model can inherit the default effort level of an earlier model, so the level in use may not be the one intended for the new model.

She adds `effort_default` to the entry and restarts the servers, because a changed setting needs a restart.